On Monday morning, an account executive sees a week crowded with customer and prospect calls. Preparing for each one separately the night before has left him rushed, and he would rather read one document that covers the whole stretch.

The Weekly Prep Brief feature of the Common Room plugin, available in the Claude marketplace, generates that document. It is a briefing covering every external call in the next seven days. According to the plugin's listing, it contains company context, attendee profiles, signal highlights, and recommended objectives. Signals are the plugin's data from product usage, engagement, and intent.

The scope has two limits that matter for his planning. The brief is defined around external calls, and its window is the next seven days. Generated on Monday, it would cover his week of outside calls and include recommended objectives alongside the background.